To have OneLogin manage user accounts in Claude, an Enterprise plan or eligible Console organization copies two credentials from the WorkOS setup flow in its Claude settings: a SCIM Base URL and a Bearer Token. They go into the Provisioning tab of the Claude app in OneLogin once Enable provisioning is on. Create user, Delete user, and Update user are all switched on too. Under Entitlements, the email attribute has to point to the OneLogin field that SAML uses, so both send one email value. Clicking "Save" finishes enabling SCIM provisioning, which Team plans cannot use.